Developers writing a handler for refused turns in Claude Managed Agents need the field definitions for what a session reports when a safety classifier declines and the session goes idle. Those definitions sit in the Claude API reference, in the `beta/sessions/events` part. One is named `beta_managed_agents_session_refusal`, and the other is `beta_managed_agents_session_refusal_stop_details`. At runtime, the refusal arrives on the `session.status_idle` event, where `stop_reason.type` or `stop_details.type` is `refusal`.